Alarms and timers in Claude on Android are set through the device's Clock app. When the user asks, for example "Set an alarm for 7 AM tomorrow," Claude automatically creates the alarm or starts the timer. The Clock app then handles it, and the user receives notifications as normal when the alarm goes off or the timer ends. Alarms and timers are supported on all Claude plans.